**Q: System blocks in the middle of a conversation, plus a breakdown of output tokens. Minimum Ruby SDK version?**

Version 1.44.0 covers both. Released on 2026-05-28, that version of the Anthropic Ruby SDK added support for mid-conversation system blocks and for `usage.output_tokens_details`. It was also the release that added the `claude-opus-4-8` model.

If you stream, there is a second version to know about. Support for `system.message` streaming events was a separate addition, made in version 1.50.0 on 2026-06-24. Versions 1.44.0 through 1.49.0 have mid-conversation system blocks and `usage.output_tokens_details` but predate the `system.message` event support, so use 1.50.0 or later when you need all three.